Choosing a technology can involve setting out requirements, producing a vendor shortlist with scores, putting together a request for proposal (RFP), and getting ready to negotiate. Help with each of these four tasks is available in Claude through one plugin, provided that the user has an IDC subscription. Its name is IDC Quanta, and this part of its work is called technology sourcing.